**Elapsed-time clock for Claude agents: format and frequency?**

*Timestamp, minutes, or something else? And how often do I send it?*

In Anthropic's elapsed-time technique, measured with Claude Opus 5.5 on the Claude API, the clock is the time that has passed so far, written in whole seconds. After 252 seconds it reads:

```text
[elapsed 252s]
```

You add one before every request, and that includes the very first request. Its place is the end of the newest `user` message in the conversation. The clock is one of the technique's two changes. The other is a sentence at the end of the task that begins "Time matters here" and tells the agent not to spend avoidable time. Anthropic's measured runs used this clock format.